# Forum answer: "I deleted a memory and it came back"

**Question.** I removed an outdated memory from our store in the Claude Console. Later it was there again with slightly different text. We run Claude Managed Agents (beta) in self-hosted sandboxes, and the store is attached with `access: "read_write"`. Is this a bug?

**Answer.** It matches the worker's conflict handling. The worker is the process on your host that copies the memory store into the sandbox as files and syncs changes both ways. A running session probably changed its copy of that file after its previous sync, and you deleted the memory in the same window.

The worker calls it a conflict when one memory changed in the store and in the sandbox since the previous sync. Your deletion counts as a change, just as a deletion by the agent would. A change on only one side is not a conflict.

At its next sync the worker settles each conflict according to what the store holds:

- **The store has a changed version and the agent edited the file.** The store's version replaces the file.
- **The store has a changed version and the agent deleted the file.** The store's version is written back into the sandbox.
- **The store's memory was deleted and the agent edited the file.** The worker creates the memory again from the file.

Yours is the third case, the only one where the sandbox side wins. It explains the different text as well: the recreated memory holds the agent's edited content, and your deletion was undone. A session that attaches the store with `access: "read_only"` can't do this, because its worker uploads nothing from that store.